Readers of an appliance manual viewer see the label "pages 5–6" beside an answer, yet page 6 has nothing on the topic. The developer printed both numbers just as they arrived.

In citations from the Claude Messages API, end values are exclusive: they mark the first position after the cited passage. A `page_location` citation, the type used for PDFs, points to page 5 alone with `start_page_number: 5` and `end_page_number: 6`. The label should subtract one from the end, which gives "page 5".

Plain text follows the same rule with `char_location`. For "The grass is green. The sky is blue.", the first sentence and its trailing space have `start_char_index: 0` and `end_char_index: 20`, and the next sentence starts at 20. In Python the values work directly as a slice:

```python
text = "The grass is green. The sky is blue."
print(text[0:20])  # "The grass is green. "
```